A "win", as the claude-api skill's `/claude-api latency-optimize` workflow uses the word, is a change backed by two pieces of evidence from the workload in question. The project's eval, its test of answer quality, must show that quality held. A measurement must also show that the wait fell. Until both exist, the word is withheld. Caching, streaming and limits get no exemption, since each Claude API workload differs from the next.